**Missing Anthropic or Salesforce marketplaces in Claude Desktop 3P**

Plugin marketplaces from Anthropic and from Salesforce aren't added automatically when Claude Desktop gets its settings from the Enterprise Admin Console. To make them available, look under **Curated by Anthropic** or **From partners** in the **Add** menu and select the ones you want. That menu is on the **Plugins** page, within **Organization settings > Desktop 3P**.